Slow or failing tasks in Cowork, the agentic workspace of Claude Desktop, can come from a Windows device that has under 8 GB of memory, which is the minimum to plan for in a Claude for Government deployment. Disk space is the other sizing figure: roughly 20 GB should be free. The drive that counts is the one where Cowork stores its workspace, namely the drive that holds `%LOCALAPPDATA%`.